`SkillParams` is the element type that fills the `Skills` list when Agent Skills are attached to a Claude API request in the Anthropic C# SDK. The list is a property of `ContainerParams`. That container object is used together with the code execution tool class `CodeExecutionTool20260521`. Agent Skills are non-beta, so the request is sent through `client.Messages.*`. The dots below stand for the skill's members.

```csharp
var container = new ContainerParams
{
    Skills = [new SkillParams { ... }],
};
```